**Changing a token or iteration limit in the middle of a Go tool run**

A conversation driven by the Anthropic Go SDK's beta tool runner may need a larger token limit or a cap on API calls partway through. Plain assignment handles both, since the runner exposes its parameters through the exported `Params` field. Two parameters are locked for the whole run in the default setup, where the conversation is kept in a message thread: `System` and `Tools`. Changing either one requires `DisableThread: true` at the time the runner is created.

```go
// Update maximum iterations
runner.Params.MaxIterations = 10

// Update maximum tokens
runner.Params.MaxTokens = 2048
```